At a farming cooperative, the engineers who maintain a crop-advice tool pick up their third-party software from the AWS catalog. They want growers' questions matched to agronomy bulletins by meaning and ask whether a suitable model can be obtained the same way.

The task calls for embeddings, numerical representations of text used to measure semantic similarity. Anthropic doesn't offer an embedding model itself. Voyage AI by MongoDB is one provider, and its models are available on AWS Marketplace. The listing party to look for is MongoDB, because the models are offered through MongoDB's seller profile. For setup, the MongoDB documentation has instructions titled "Deploy Voyage AI models using AWS Marketplace."

This route is an alternative to creating a model API key in MongoDB Atlas and calling the models with the `voyageai` Python package, the TypeScript client or HTTP requests.